A team whose API key lives outside the Default workspace has one substitution to make when linking to a Claude Managed Agents session trace: the workspace ID goes where `default` would be. A Go program can therefore build the link from two values, the workspace segment and `session.ID`. For keys in the Default workspace, the result is `https://platform.claude.com/workspaces/default/agents/sessions/<session ID>`.

```go
workspace := "default" // use the workspace ID if the key is not in the Default workspace
fmt.Printf("https://platform.claude.com/workspaces/%s/agents/sessions/%s\n", workspace, session.ID)
```